**Question:** Beyond what SPIFFE defines, which extra claims does Anthropic expect in a JWT-SVID, and do I set them by hand in SPIRE?

**Answer:** Two: `iss` and `iat`. Workload Identity Federation for the Claude API requires both on the JWT-SVID (the signed JWT carrying a workload's SPIFFE identity). The JWT-SVID spec mandates neither one, so whichever SPIFFE implementation you run has to be configured to populate them.

With SPIRE you only configure one of them. `iat` is set automatically, while `iss` comes from SPIRE Server's `jwt_issuer` setting. This `server.conf` excerpt shows only the relevant settings:

```text
server {
    trust_domain = "prod.example.com"
    jwt_issuer   = "https://oidc-discovery.prod.example.com"
    # ...
}
```

Use the same value that you register as the federation issuer's `issuer_url`.